**Spot the bugs: a C# polling loop that never finishes**

This snippet is meant to submit a Claude message batch with the Anthropic C# SDK, wait for it, and then read its output. `client` is an `AnthropicClient`, and `batchParams` is a `BatchCreateParams` object built earlier. One defect is visible in the code, and a second is planned in the final comment.

```csharp
var batch = await client.Messages.Batches.Create(batchParams);

while (batch.ProcessingStatus != "ended")
{
    await Task.Delay(TimeSpan.FromSeconds(60));
    await client.Messages.Batches.Retrieve(batch.ID);
}
// TODO: call a Results method here
```

**What is already right.** `Create` is awaited, receives a `BatchCreateParams`, and returns the batch object whose `ID` and `ProcessingStatus` the loop uses. Comparing `ProcessingStatus` directly with the string `"ended"` is the completion test in Anthropic's C# example, and so is the 60-second wait between checks. Reading output only after the loop is also correct.

**Bug one: the discarded return value.** `Retrieve` is called, but its result goes nowhere, so the condition keeps testing the object that `Create` returned. The status is refreshed by reassigning the variable:

```csharp
batch = await client.Messages.Batches.Retrieve(batch.ID);
```

**Bug two: the method in the comment.** `client.Messages.Batches` has no `Results` method in the C# SDK. Output is read with `ResultsStreaming`, which takes the batch ID and is consumed with `await foreach`:

```csharp
await foreach (var item in client.Messages.Batches.ResultsStreaming(batch.ID))
{
    Console.WriteLine(item.CustomID);
}
```

With both repairs, the loop exits once a retrieved batch reports `"ended"`, and the stream then prints the `CustomID` label of each request as its result arrives.